**Been digging through the HTTP response headers for something like a cache HIT/MISS flag from the Claude Messages API. Am I looking in the wrong place?**

Look in the JSON body. The Claude Messages API reports prompt caching activity in the response's `usage` object, through two fields: `usage.cache_creation_input_tokens` and `usage.cache_read_input_tokens`. When a request carries a `cache_control` marker, those are the values to inspect to verify that it gets cache hits.

With the curl output captured in a shell variable called `response`, `jq` pulls them out:

```bash
echo "$response" | jq -r '.usage.cache_creation_input_tokens'
echo "$response" | jq -r '.usage.cache_read_input_tokens'
```

Stick with `jq` here and avoid `grep` or `sed`. JSON strings can hold any character, so regex parsing breaks on quotes, escapes or multi-line content.